**A job that ran with warnings on `ant` v1 now halts on v2**

Consider an automation job that has been printing a deprecation notice about its credential flag since `ant` v1.27.0. After the Claude API CLI is upgraded to v2.0.0, the same command no longer runs. Credentials typed as command-line values can be seen in shell history and process listings, so the CLI stopped accepting them that way. The error text is `flag provided but not defined`, and the removed flags behind it are `--api-key` and `--auth-token`.